**Q: I've got a Claude Code command that only needs a file path, and I'd like to be able to automate it later. I figure plain arguments beat an interactive prompt here. Am I right?**

You are. The plugin-dev plugin's command-development skill (in `anthropics/claude-plugins-official`) recommends command arguments over the AskUserQuestion tool, which stops to prompt the user with options, in four cases. The first is simple values such as file paths, numbers and names. The second is known inputs that the user already has. The third is scriptable workflows that should be automatable, and the fourth is fast invocations where prompting would slow things down. Your command matches both the first and the third case. The skill reserves AskUserQuestion for input such as explained choices, multi-select lists and workflows that adapt to answers.